**Converting MCP types for the Claude API in Python**

Tools, prompts and resources fetched from a Model Context Protocol (MCP) server arrive as MCP types, while Claude API requests take Anthropic API types. Instead of writing that conversion by hand, a Python program can use the MCP helpers in the Anthropic SDK. Install the optional extra with `pip install anthropic[mcp]`, on Python 3.10 or later, and import from `anthropic.lib.tools.mcp`.

```python
from anthropic.lib.tools.mcp import async_mcp_tool, mcp_message, mcp_resource_to_content
```